**`refresh_connection()` in the Linked billing Python sample**

`refresh_connection(connection_id, *, force=False)` is the function in Anthropic's Python sample for Claude Platform Linked billing (Claude Platform OAuth beta) that a schedule calls for each customer. A connection is the record that ties a customer's Claude organization to one of the app's user profiles. The function returns `(access_token, expires_at)`, with the expiry in Unix seconds. While more than `REFRESH_MARGIN_SECONDS = 600` seconds remain, it hands back the stored token unchanged. With `force=True`, it refreshes a token that isn't close to expiry. Here, `tokens` is the record loaded from the secret store:

```python
REFRESH_MARGIN_SECONDS = 600

# inside refresh_connection(connection_id, *, force=False):
if not force and tokens.expires_at - time.time() > REFRESH_MARGIN_SECONDS:
    return tokens.access_token, tokens.expires_at
```